For a fitness-tracker firmware project, a developer has a sentence asking Claude Fable 5.1 to request unrelated files together, and plans to send it once when the session opens. The coding session may run for dozens of tool rounds.

The tool-call batching nudge goes at the end of the current request, so it is sent again on every round. Whenever the application returns tool results, it appends the user message holding those results and then adds the nudge as a turn-scoped system message. That is a `role: "system"` entry in `messages` with `clear_at: "next_user_message"`, which the Claude API clears after a later user message arrives. The feature is in beta and requires the header `mid-conversation-system-clear-at-2026-08-21`.

```text
First privately list what you need next; then request every item that doesn't depend on another's result in this one response.
```

Earlier copies remain in place, unedited.